**From stream events to one message object in PHP, step by step**

*Question:* Beginner question. Once `createStream` in the Anthropic PHP SDK has given me a stream, what exact sequence of calls turns it into a finished Claude message?

*Answer:* Four calls on `MessageAccumulator`, the SDK's class for assembling stream events. Create it with `forMessages()`, pass every event to `accumulate()`, confirm with `isComplete()` that the stream finished, and fetch the result with `message()`.

```php
use Anthropic\Lib\Streaming\MessageAccumulator;

$stream = $client->messages->createStream(
    model: 'claude-opus-5-6',
    maxTokens: 64000,
    messages: [['role' => 'user', 'content' => 'Write a haiku']],
);

$accumulator = MessageAccumulator::forMessages();
foreach ($stream as $event) {
    $accumulator->accumulate($event);
}
if (!$accumulator->isComplete()) {
    throw new RuntimeException('The stream ended early');
}
$message = $accumulator->message();
```

The named parameters require SDK v0.5.0 or later. For `->beta->messages` streams, the first call becomes `forBetaMessages()`.